A session override in Claude Managed Agents (beta) can replace `model`, `system`, `tools`, `mcp_servers` or `skills` for a single session while the agent stays unchanged. Overriding `model` swaps out the agent's whole `model` object, so the agent's `effort` isn't carried over. For a specific effort level in that session, put `effort` inside the override's `model` object:

```json
{"id": "claude-opus-5-6", "effort": "high"}
```